Priya runs the build servers at a robotics lab and installs every tool on them by hand from an internal mirror. One morning in December 2026, two engineers whose laptops had just updated could no longer open their remote coding sessions on those servers.

A likely cause was Claude Desktop v18.35363.2 (2026-12-04), which changed what SSH hosts need for Code sessions. The release bundled Claude Code 2.1.335 and required that version on the hosts, along with SSH helper version 3754268ff2b79cd48061380c856bf0e0153061f7. Administrators who install these themselves, or serve them from their own mirror, had to add both before computers updated. Until they did, updated computers might not start or reach SSH sessions there.

Priya's fix was to add both versions to her mirror. The same pair also served laptops on 18.35363.0, which many computers got first and which had the same Claude Code and SSH helper versions.